When a Claude Managed Agents session pauses at its budget, its spend at list prices usually sits slightly beyond the old cap. A new cap derived from the old one may therefore be too low, which produces a 400: `budget.max_list_cost must be greater than the session's consumed list cost`. Raising and lowering are both permitted as long as the result strictly exceeds consumption. The figure to base the new cap on is the session's reported `usage.list_cost`.